**A shared `CLAUDE.md` for Claude Code teams**

`CLAUDE.md` works best, according to the Claude Code team, as a single file at the repo root that is checked into git and edited by the whole team. The key practice is to add to it anytime Claude does something incorrectly, so Claude Code knows not to repeat the mistake. Claude can write the entry itself, since the team finds it very good at writing its own rules. End each correction with:

```
Update your CLAUDE.md so you don't make that mistake again.
```